**Can Claude do QC on scRNA-seq data? What conventions does it follow?**

Yes, with the `single-cell-rna-qc` skill. This skill gives Claude the ability to perform quality control (QC) on single-cell RNA-seq data, and it follows scverse best practices. It fits the single-cell data processing use case of Claude for Life Sciences, which covers bioinformatics and computational analysis with automated cell population identification. If quality control is the step you need, `single-cell-rna-qc` is the exact name to look for.